`/claude-api` is the command that manually invokes the `claude-api` Agent Skill, and it works in any environment where the skill is installed. A subcommand or prose can follow it, though neither is required.

```text
/claude-api
```

The skill does not activate for general programming tasks, for ML or data-science work, or for code that imports other AI SDKs such as OpenAI's.